At a software startup, the operations lead, Tomás, finds that the company's messaging is spread everywhere. Positioning notes sit in Notion, old decks in Google Drive, a half-finished style page in Confluence, and the phrases that work with customers turn up in Gong calls and Slack threads. He wants one reference that AI-written drafts can follow.

According to its listing in the Claude marketplace, the Brand Voice plugin searches across Notion, Google Drive, Confluence, Gong, Slack and meeting transcripts. From these it distills the strongest brand signals into a single source of truth, and it then applies those signals to every piece of AI-generated content. The listing summarizes the process as turning scattered brand materials into enforceable AI guardrails automatically, and it claims that the more a team creates with Claude, the more consistent its brand becomes.